The supplier-caused flag belongs to the `inspection-to-capa` skill in the Claude for Manufacturing plugin, which ranks candidate causes for a nonconformance. The flag is raised when the leading candidate points at purchased material. Raising it is the trigger into Chain 5, which is the skill named `supplier-escape-to-alternate-source`.